Hana, an operations analyst, wants a table showing which workspaces a federation rule is enabled in, with readable names and dates. She needs field names for the columns.

The Claude API's beta List Federation Rule Workspaces endpoint (`GET /v1/organizations/federation_rules/{federation_rule_id}/workspaces`) returns a `data` array of explicit per-workspace enablements. An example item, with placeholder values, has six fields:

```json
{
  "created_at": "2024-10-30T23:58:27.427722Z",
  "created_by_actor_id": "created_by_actor_id",
  "federation_rule_id": "federation_rule_id",
  "type": "federation_rule_workspace",
  "workspace_id": "workspace_id",
  "workspace_name": "workspace_name"
}
```

Hana maps `workspace_name` and `workspace_id` to her workspace columns, `created_at` to the date column, and keeps `created_by_actor_id` and `federation_rule_id` for reference. The `type` field holds the value `"federation_rule_workspace"`. Fetching the data takes an OAuth access token with the `org:admin` scope, and Admin API keys are not accepted.